**Queuing a message while Claude is busy (TypeScript Agent SDK)**

A message sent mid-turn through the TypeScript Agent SDK arrives, by default, within that same turn, right after Claude's current tool calls complete, or opens the next turn if the current one finishes beforehand. An app that wants the message to wait for the end of the turn and then run as its own new turn can ask Claude Code to hold it. Both timings come from the `priority` field of `SDKUserMessage`: `'next'` (or no field) gives the default, and `'later'` holds the message. The third allowed value is `'now'`.

```typescript
const followUp: SDKUserMessage = {
  type: "user",
  message: { role: "user", content: "Now write a changelog entry" },
  parent_tool_use_id: null,
  priority: "later",
};
```